**Q: Does it really change anything in Claude Code whether I name a file or put @ in front of it?**

It does. Lydia Hallie's article on Claude Code sessions says how much Claude reads mostly depends on how much it must work out itself. "The tests are failing" leads to a grep or two and some file reads, which stay in the context. "Fix the failing test in utils.test.ts" costs one Read tool call. An @-mention avoids even that, because Claude Code attaches the file to your message before sending:

```
Fix the failing test in @utils.test.ts
```

The file takes the same room in the context either way. Mention it once per conversation, since @-mentioning it on a later turn generally attaches a second copy.